Two `null` values in this restriction on a Claude Platform user profile mean different things:

```json
{"type": "restriction", "id": "enac_011CZkZEq4TnWb7xLfRgPm2v", "reason": "fraud_or_abuse", "action": null, "opened_at": "2026-10-02T19:30:00Z", "expires_at": null}
```

The one in `expires_at` signals that no date is set for the restriction to end on its own. The one in `action`, the field for what the end customer can do to clear it, appears on every entry. The timestamp in `opened_at` marks when Anthropic opened the restriction. Objects of this shape make up the profile's `enforcement_actions` list.